**Q: To fetch a single PagerDuty incident I just put its incident number in the URL path, correct?**

No. `GET /incidents/{id}` expects the incident's alphanumeric ID, which has the form `Q...`, and not its `incident_number`. The endpoint reference of the pagerduty-api skill, in the PagerDuty plugin of Anthropic's claude-tag-plugins repository, makes this distinction explicitly for the endpoint that returns one incident.

```
GET /incidents/{id}
```

An incident therefore has two identifiers that are easy to confuse. The value to place in `{id}` is the alphanumeric one that begins with `Q`; the `incident_number` is the wrong value for that path.